**What order should things happen in when I build an iOS app on the Zoom Meeting SDK?**

The Zoom plugin for Claude, a partner-built plugin in the anthropics/knowledge-work-plugins repository, includes a Meeting SDK iOS lifecycle workflow guide with a six-step core sequence:

1. App launch and permission strategy.
2. SDK initialization and auth callbacks.
3. The join/start decision branch.
4. In-meeting event wiring.
5. Background/foreground transitions and interruption recovery.
6. Leave/end and cleanup.

Three of the steps cover getting into a meeting, two cover the time spent inside it, and the last covers leaving or ending it and cleaning up.